**Surely `['type' => 'adaptive']` is enough to read Claude's reasoning in the response? A colleague says Claude Sonnet 5 needs one more key, and I'm doubtful.**

Your colleague is right. Whether the thinking text is returned is governed by the `display` key in the `thinking:` array, and it is an opt-in. On Claude Fable 5/5.1/5.2, Mythos 5/5.1/5.2, Opus 4.7 and later, and Sonnet 5 and later, the default is omitted, which means the thinking text arrives empty. In the Anthropic PHP SDK, `$block->thinking` then has nothing to show.

Pass this argument to `$client->messages->create(...)` to receive the thinking in summarized form:

```php
thinking: ['type' => 'adaptive', 'display' => 'summarized'],
```

Leave `display` out when your application only uses the final answer.